A Console Admin API key doesn't belong to a user or a service account. For that reason it stays barred from some Claude Admin API sensitive actions (requests that can change access, weaken protections, or move data) even when **Allow API keys to perform sensitive actions** is on in the Claude Console. Adding an OpenTelemetry destination is one of the actions that remain out of its reach.